To keep working across versions of Zoom's Meeting SDK for Linux, a bot should be tested against the real header files shipped with the SDK, not against examples in documentation. It should find out which SDK version it has, either when compiled or when running, and confirm that a capability exists before it calls the method, as when `CanStartRawRecording()` precedes `StartRawRecording()`. Raw data should use heap memory mode. The Zoom plugin in anthropics/knowledge-work-plugins gathers these points in its "Resilient Bot Checklist".